**How to test a Zoom S2S token request**

These steps follow the OAuth runbook in the partner-built Zoom plugin for Claude. S2S (server-to-server) is the Zoom OAuth flow that uses the grant type `account_credentials`.

**1. Check the app.** The runbook requires that an app using `account_credentials` support the S2S flow. An app using `authorization_code` has a different requirement, since its app and redirect configuration must support user consent.

**2. Use the right endpoint.** Zoom OAuth has two URLs. The authorize URL is `https://zoom.us/oauth/authorize` and the token URL is `https://zoom.us/oauth/token`. If a token request comes back as a 404 or as HTML, check which endpoint is being called.

**3. Request a token.** Send a POST with the client ID and client secret joined by a colon, base64-encoded and placed in an `Authorization: Basic` header. The body is form-urlencoded.

```bash
curl -X POST "https://zoom.us/oauth/token" \
  -H "Authorization: Basic $(printf '%s:%s' "$ZOOM_CLIENT_ID" "$ZOOM_CLIENT_SECRET" | base64)" \
  -H "Content-Type: application/x-www-form-urlencoded" \
  -d "grant_type=account_credentials&account_id=$ZOOM_ACCOUNT_ID"
```

The first of the runbook's three quick probes passes when the response is JSON containing `access_token`.

**4. Try the token.** The second probe is a call to `/v2/users/me` with the bearer token, which should succeed.

```bash
curl -X GET "https://api.zoom.us/v2/users/me" \
  -H "Authorization: Bearer $ZOOM_ACCESS_TOKEN"
```

The remaining probe looks at the redirect callback, which should receive a `code` and a valid `state`.

**5. Investigate a failing API call.** Where auth looks valid but the API fails, the runbook says to verify the app type, the scope level and the account ownership assumptions.